Suppose a backend service has to do two jobs: pass a user's message to Claude, and start an agent session in a managed cloud sandbox. The first job uses a Claude model and the second uses Claude Managed Agents. A single RESTful interface lets the service's code do both. It is hosted at `https://api.anthropic.com`, and it is called the Claude API.